Calls to outside services and requests to the internet are both unavailable to a Skill's scripts when the Skill is used through the Claude API. A developer whose Skill tries to pull live data from a third-party web API runs into this limit. It is the no-network constraint on Agent Skills, the packaged instructions and code that extend Claude. The Claude API is the surface it covers; Claude Code permits full access, and claude.ai varies with user or admin settings.